Someone who wants to create, send, track, and manage e-signature documents and templates from Claude can find a plugin for that work in the Claude marketplace on claude.com. The plugin is named SignWell. By its listing's own description, it is a Model Context Protocol (MCP) server, and the workflows it orchestrates are SignWell's e-signature workflows, spanning both documents and templates.